A wind farm operator wants a diagnostics agent to run shell commands next to a telemetry server that the public internet can't reach. The site engineer asks who will look after the machines that execute those commands.

In Claude Managed Agents (beta), the fit is a self-hosted sandbox, and the engineer's own team looks after it. A worker, the program that carries out the agent's bash and file tool calls, runs on hosts that the team operates. Four jobs come with those hosts: hardening the sandbox image, controlling network egress, storing and rotating the environment key that the worker authenticates with, and keeping sessions isolated from each other. On Claude Platform on AWS and Claude Models on Google Cloud (Anthropic managed), the worker uses the platform's credentials instead of that key. A cloud environment, the default option, leaves the team nothing to operate.